**Comparing the Four Capabilities Cyera Lists on the Claude Marketplace**

Cyera, an AI security vendor, presents four capabilities on its Claude Marketplace page, which features its product Cyera Agent Guardian. Each pairs a goal with a mechanism. All four entries below are the company's own claims.

| Heading | Goal | Mechanism |
|---|---|---|
| Enable Safe AI Adoption at Scale | Let development and business teams innovate rapidly, without the friction of restrictive blocks | A comprehensive runtime safety net |
| Eliminate the Visibility Blindspot | Know all sanctioned and shadow agents | A continuous, real-time inventory that maps their dependencies, tools and data connections |
| Stop Agents from Executing Destructive Actions | Halt actions before they can cause harm | Interception at execution of out-of-policy commands, unapproved database modifications and unauthorized external transfers |
| Govern with High-Precision Data Context | Keep autonomous systems strictly within their authorized business boundaries | Agent Guardian anchored in the data itself, using "industry-leading classification" |

The capabilities differ in what they act on. The inventory concerns the agents themselves and what they are connected to, and it counts shadow agents alongside the sanctioned ones. Interception concerns individual actions, and Cyera names three kinds. The governance capability concerns data, since classification is what Cyera says holds autonomous systems to their authorized boundaries. The adoption capability is framed around people, namely the developers and business teams whom restrictive blocks would otherwise slow.